**Q: Doesn't interrupting a query in the Claude Agent SDK for TypeScript wipe everything I had queued? I assumed so, but some messages ran afterward.**

Queued async messages can still run after an interrupt, and the SDK tells you which. Version 0.3.205 of the TypeScript SDK added `still_queued` to interrupt control responses, listing the UUIDs of queued async messages that will still run. In the same release, `Query.interrupt()` began returning that typed receipt, and `system/init` began advertising an `interrupt_receipt_v1` capability for feature detection. To cancel the queue too, 0.3.219 added an opt-in `cancel_queued` to the interrupt control request (capability `interrupt_cancel_queued_v1`), which cancels queued and pending-dispatch messages alongside the abort.